In Day Zero startups, the person who builds and maintains integrations between company systems is almost always the founder, Anthropic observes in "The founder's playbook: Building an AI-native startup." Those systems include a startup's project management tool, its communication stack and its data sources. In its discussion of workflow automation, the playbook says one product connects to them with nobody having to do that building and upkeep: Claude Cowork.